Four questions break down the way a rival communicates value. What category does it claim (CRM, project management, collaboration platform)? What sets it apart there (AI-powered, all-in-one, developer-first)? What outcome does it promise (close deals faster, ship products faster, never miss a deadline)? What evidence backs that up (customer logos, metrics, awards, case studies)? In order, these are Level 1 Category, Level 2 Differentiator, Level 3 Value Proposition and Level 4 Proof Points, which form the message architecture analysis in the competitive-brief skill of Anthropic's product-management plugin.